"Half the file must be missing," thinks a veteran Java programmer trying Claude for an aquarium's feeding-schedule announcements. The starter code he was handed has no `public class` line, and his laptop still has an older JDK.

The file is complete. The Claude API quickstart for the Anthropic Java SDK, `QuickStart.java`, has no class declaration: four imports are followed by a `static void main()` method that prints with `IO.println`. It needs JDK 25 or later, so he upgrades first.

```java
import com.anthropic.client.okhttp.AnthropicOkHttpClient;
import com.anthropic.models.messages.Message;
import com.anthropic.models.messages.MessageCreateParams;
import com.anthropic.models.messages.Model;

static void main() {
    var client = AnthropicOkHttpClient.fromEnv();
    var params = MessageCreateParams.builder()
        .model(Model.CLAUDE_OPUS_5_6)
        .maxTokens(1000)
        .addUserMessage("Announce the 2 pm otter feeding.")
        .build();
    Message message = client.messages().create(params);
    for (var block : message.content()) {
        block.text().ifPresent(textBlock -> IO.println(textBlock.text()));
    }
}
```

The file goes in the project's Java source directory, usually `src/main/java/`.